A translation bureau's developer keeps looking for a way to rerun the check on a glossary plugin. The version shows an error, the explanation field is empty, and he assumes that the text failed to load.

In the Plugins API, an empty explanation is the answer. A content scan with `status` `errored` and a `null` `reason` was prevented by a compliance configuration, such as zero data retention or customer-managed encryption keys. While that configuration is in place, no new scan can run.

He can store a new version instead. It is not scanned and reads `content_scan: null`. For an organization-owned plugin in a `manual` marketplace, storing means uploading a version. Once the configuration is gone, he gets a new scan, either by uploading the same files as a new version or by retrying in claude.ai if a retry is offered there.